`/v1/agents`, `/v1/sessions` and `/v1/environments` are the endpoints to which the Claude Managed Agents data handling status applies. That status has two parts. The endpoints are not eligible for HIPAA, and they are not eligible for zero data retention (ZDR), except for self-hosted Managed Agents under Legacy ZDR. These terms accompany memory stores, the beta feature for agent memory that survives across sessions.